**Do I need an aliased admin provider just to onboard a team?** I've seen `provider = anthropic.admin` elsewhere and assumed it was mandatory for creating a workspace, service account, issuer, and rule.

It isn't required for that alone. Those are organization resources, and the Anthropic Terraform provider's team example applies them through the default provider block after `ant auth login --profile admin --scope org:admin`. An aliased block becomes necessary only if the same configuration also manages Managed Agents resources in a workspace that already exists. A workspace that Terraform creates is a separate case: its Managed Agents resources go in a second configuration. Don't expect the team's GitHub Actions workflow to apply the onboarding resources, either. Its federation rule has the `workspace:developer` scope, which on the Claude API manages only resources inside the workspace.